**Six tools named for implementation and evidence**

Implementation appears in the names of three tools in one Claude marketplace listing: `log_implementation_note`, `record_implementation_finding` and `verify_implementation`. Evidence appears in three more, namely `query_evidence`, `create_evidence` and `link_evidence`. Both groups come from the tool list of Pathmode, the plugin that connects AI agents to what it calls a product team's Intent Layer.